**Two campus bots, both "on Bedrock"**

A university runs a course-advising bot on Amazon Bedrock and a library bot on Amazon Bedrock (bedrock-runtime). A developer adding uninterrupted summarizing of long chats assumes that one list of models serves both.

The lists differ. Background compaction, the beta feature (`compact-2026-09-04`) in which a summary request runs while the conversation goes on and its block is swapped in later, is listed per platform:

- **Listed on bedrock-runtime but not on Amazon Bedrock:** Claude Fable 5.2, Mythos 5.2, Opus 5.6, Opus 4.6, Sonnet 5.6 and Sonnet 4.6.
- **Listed on Amazon Bedrock but not on bedrock-runtime:** Claude Mythos 5.

A library bot on Claude Sonnet 4.6 therefore qualifies, while the advising bot on that same model would not. With Claude Mythos 5 the outcome reverses. On bedrock-runtime, the feature is reached through the InvokeModel API with the beta in the request body.